# Questions and answers for a Claude Enterprise access review

An access review with the Admin API typically walks through groups, which connect members to custom roles, and then looks at outstanding invites.

**How do I learn what a group grants?**
Start from `role_ids`, the list of custom role IDs attached to the group. Look each one up with the custom role endpoints, including `GET /v1/organizations/rbac_roles/{rbac_role_id}/permissions`. A lookup returns 404 for your key if the role belongs to another organization under your parent organization, since role catalogs are per organization while groups are shared.

**Can I record a group as having no roles when `role_ids` is `null`?**
No. An empty array, `[]`, is what shows a group without roles. A `null` signals a degraded read in which role data was temporarily unavailable, and the request should be retried.

**Which groups came from our identity provider?**
Those whose `source_type` is `scim`. Groups made in claude.ai carry `direct`.

**Do unanswered invites use up seats?**
They do when the plan draws from a finite pool of purchased seats: a pending invite occupies one. The seat comes back when the invite is withdrawn, when it expires, or when the member is removed later on.

**The review found an invite with the wrong role. What fixes it?**
Withdraw it and create a replacement, which is also the procedure for a wrong email address. Withdrawal works only while the invite's status is `pending`, so an invite that reads `accepted` or `expired` cannot be withdrawn.